To cap how many tokens a Claude response may contain, a Rust program sets a limit on its request params before making the call. The Claude API Rust SDK provides `max_tokens()` for this:

```rust
let params = params.max_tokens(64000);
```

With a value like this one, the next line should be a streaming call, `client.messages().create_stream(params)`, not `create()`. The threshold is 21,333, and 64,000 lies above it. Under the default timeout, a non-streaming `create()` with a limit over that threshold fails before the request is sent.